Handling a pending tool call in Claude Managed Agents begins with working out what the session wants from the client. One possibility is a confirmation: the call's `evaluated_permission` is `ask`, and the client responds with `user.tool_confirmation`. The other is a result: the call was made to a custom tool, and the client responds with `user.custom_tool_result`. An event handler can branch on these two cases and send the corresponding `user.*` event for each.